`sandbox.credentials.awsPairs` and `sandbox.ripgrep` are values that Claude Code takes whole when the managed setting `managedSourcesBehavior` is `"merge"`, the mode that combines an organization's admin sources. The highest source that sets the key supplies its value, and entries or fields from lower sources are not combined into it. This handling requires Claude Code v2.1.257 or later, while merging itself requires v2.1.242. Other strings, numbers and Booleans that no special rule covers, such as `cleanupPeriodDays` and `model`, also come from the highest source that sets them.